A sailing club's volunteer programmer wants an assistant that can schedule several regatta events from one request. She expects to write repeat-until-done code that runs each function Claude asks for and feeds back the result, and she wonders whether that code must stay hers to maintain.

That cycle is called the agentic loop, and Claude Platform offers the tool runner, an SDK abstraction that can take the place of a hand-written version.

Anthropic's "Build a tool-using agent" tutorial teaches both. It develops a calendar-management agent around a `create_calendar_event` tool in five rings, each a complete program adding exactly one concept. Ring 1 makes a single tool call, and Ring 2 introduces the loop. By the end she will have written the loop by hand and then replaced it with the tool runner. Any ring can be copied into a fresh file and run without code from earlier rings.